Knowing who a prospect deals with is less useful to a sales rep than knowing what each relationship means. For that reason, the S&P Global plugin's tear-sheet skill attaches a short explanation in parentheses to each customer, vendor, partner and competitor it lists. Its illustrative patterns include "AWS — vendor (primary cloud infrastructure)" and "Deloitte — partner (implementation for enterprise clients)". The rule covers all entries under Key Relationships & Ecosystem in the skill's Sales / Business Development template, which calls this explanation a parenthetical descriptor.